Three housemates at different stages of university life, a second-year undergraduate, a history master's student and a chemistry postdoc, all want to organize something about AI at their school. They wonder whether they would be competing for the same role.

Anthropic's Claude campus program sorts applicants into three tracks by level of study, so each housemate has a separate path. Undergraduates apply to lead a Claude Builder Club, a campus club for AI builders. Master's students in STEM or the humanities apply to lead Claude Campus Conversations, which centers on discussion groups and events about AI and society. PhD students and postdoctoral researchers who use AI to advance research apply to lead Claude Science workshops for fellow researchers. The undergraduate fits the first track, the historian the second and the chemist the third. The program is closed for Fall 2026.